**Q: Linear mutations give me back a `lastSyncId`. I've been ignoring it in my one-off scripts. Is that okay, and what's it actually for?**

That's fine for one-off calls. The Linear GraphQL API reference in the `linear-api` skill of Anthropic's claude-tag-plugins repository says `lastSyncId` is for use with Linear's sync APIs for incremental replication, and that one-off calls can ignore it.

The value appears because Linear mutations return a payload shaped like this:

```
{ success, lastSyncId, <object> }
```

If you are replicating Linear data incrementally through the sync APIs, `lastSyncId` is the value you would use. For a script that makes a single change, the part of that payload the reference tells you to always check is `success`.